A Remote Control session in Claude Code runs locally from start to finish. Remote Control lets claude.ai/code or the Claude mobile app connect to a session on your machine, but Claude itself keeps running there, so code execution and filesystem access never move off that machine. The web and mobile interfaces act as a window into the local session. For that reason, the computer must stay powered on and the `claude` process must keep running.